A `404` for a request through a Claude Enterprise MCP tunnel is a reason to inspect the connector URL, since its path may be wrong. A `421` or a redirect falls under the documented proxy errors. You meet these results when checking how the proxy routed the request to your MCP server. At that step the `mcp-proxy` log contains either a proxy error or `request completed` with the status that your server returned.